**Q: Our proposed name comes close to a very well-known brand. How far does the ip-legal `clearance` skill go on dilution or trade dress?**

A: Only as far as a preliminary flag. The `clearance` skill, the first-pass trademark triage in the ip-legal plugin of Anthropic's claude-for-legal repository, says it does not evaluate trade dress, trademark dilution or famous-mark claims beyond that. On dilution it gives a specific reason: "Dilution under the TDRA requires a fame analysis this skill does not attempt." The memo from `/ip-legal:clearance` can mark these issues for attention, but it won't assess how famous the other brand is or how strong a claim would be. The skill leaves the evaluation of the mark to a registered trademark attorney.